`IP validation failed` in the log of a Claude Enterprise MCP tunnel proxy calls for a look at the address behind the MCP server's hostname. Resolve the name on the proxy's host or, for a Helm install, from a pod in the cluster. In this example, `docs-mcp.example.corp` stands in for your server's hostname:

```bash
dig +short docs-mcp.example.corp
```